# Anatomy of a Claude Messages API response, field by field

Below is a complete JSON body returned by the Claude Messages API after Claude finished an answer on its own.

```json
{
  "id": "msg_01234",
  "type": "message",
  "role": "assistant",
  "content": [
    {
      "type": "text",
      "text": "Here's the answer to your question..."
    }
  ],
  "stop_reason": "end_turn",
  "stop_sequence": null,
  "stop_details": null,
  "usage": {
    "input_tokens": 100,
    "output_tokens": 50
  }
}
```

**`id`, `type`, `role`.** These identify the object as a `message` from the `assistant`.

**`content`.** This is an array of blocks. The one shown is a `text` block holding the answer.

**`stop_reason`.** All successful responses carry this field, and it records why generation ended. It is not an error report: an error means the API failed to process the request, while a `stop_reason` describes a request that was processed. Application code reads the value and picks one of four paths: accept the output unchanged, carry the conversation forward, try again, or switch to a different model. The value `end_turn` marks natural completion.

**`stop_sequence`.** In this example the field is `null`. It matters when the request supplied custom `stop_sequences` and Claude emitted one of them. The response then has `stop_reason: "stop_sequence"`, and this separate field names the sequence that ended generation.

**`stop_details`.** This field is also `null` in the example. It is the field to read when `stop_reason` is `"refusal"`, which means Claude declined to respond. After inspecting it, retry the request on a fallback model.

**`usage`.** The `input_tokens` and `output_tokens` counts appear here, 100 and 50 in this response.